**I'm reviewing a teammate's PR whose Claude API thinking-block test passes. What would make that pass worthless?**

The test exercises the prefix check, which confirms that nothing before a thinking block changed. A clean run means no error and no `prefix_binding_mismatch` entry. Ask four questions:

- Did the session contain any thinking blocks?
- Does the code send thinking back, or strip it all?
- Does the model have preserved thinking, as `claude-opus-5-6` does?
- Was the beta header `thinking-binding-controls-2026-08-01` sent? Without it, the model might let failing blocks through with no error.

No thinking blocks, stripped thinking, a model without preserved thinking, or a missing header on a model that might let failures through each means the run proves nothing. Even a sound pass covers only the blocks checked in the sessions that ran.